Eight tools are available to Claude for working with bioRxiv and medRxiv, the servers that host biological and medical research papers posted before peer review. In the order that the Claude marketplace lists them, they are `search_biorxiv_publications`, `search_by_funder`, `get_categories`, `get_preprint`, `search_published_articles`, `search_publisher_articles`, `search_preprints` and `get_content_statistics`. Together they make up the tool set of the bioRxiv Connector.